**Questions and answers on the Oct 20, 2026 Claude Tag changelog entry**

*How many changes does the entry describe?*
It describes two. The headline change lets admins set up Claude for a public Slack channel before Claude has joined it. The second concerns editing on the admin pages in large organizations.

*Was the headline feature released as final?*
Anthropic's Claude changelog labeled the entry Beta when it appeared on Oct 20, 2026.

*Which account types are listed?*
Team and Enterprise are the two account types named for the feature.

*Which people and which surface does it target?*
The department label reads IT and admins, and the surface label reads Slack.

*What is the change for large organizations?*
In the changelog's words, "In large organizations, plugin, skill, and bundle edits on the admin pages also work while the channel list is still loading." Three kinds of edit are named there: plugin edits, skill edits and bundle edits. The statement is made specifically about large organizations, and it covers the period before the channel list has finished loading.

*Does advance setup cover every kind of channel?*
The title and text of the entry refer to public channels. The title is "Set up Claude for a public Slack channel before it joins," and no other channel type is mentioned.